One line does the real work in Mateo's recipe-planning app: it hands a user's message to the agent and waits for the answer.

```python
result = await Runner.run(agent, msg)
```

That is OpenAI Agents SDK code. He has already converted his tools and settings for Claude and needs the replacement for this call.

In the Claude Agent SDK for Python, `Runner.run(agent, msg)` maps to the `ClaudeSDKClient` context manager. The developer drives the loop, and the agent's final answer is in `ResultMessage.result` once the loop finishes. Reusing the same `ClaudeSDKClient` is also how the OpenAI Agents SDK's client-managed Sessions are ported, which suits Mateo's users, who follow up with requests such as "make it vegetarian".

The SDK has a second entry point, the `query()` function, which is stateless. Since Mateo's conversations run over several turns, he builds on `ClaudeSDKClient`.